**Layers of Claude administration: parent, organization, workspace**

Administration of Claude is easier to follow as a set of nested layers, each with its own concerns.

The outermost layer is the parent organization, which a company with Claude Enterprise normally has. It holds linked organizations of either kind: Claude Enterprise organizations, for using apps such as claude.ai, and Claude Console organizations, for building with the Claude API. Single sign-on is configured here for all of them. Some features are also switched on once at this layer and then apply to each linked organization, and the Compliance API is one of these. The layer is not always present, since a Claude Console organization can stand alone without any parent.

The middle layer is the individual organization. In a Claude Console organization, Console Admin API keys manage the organization as a whole. One use of such a key involves the Compliance API, whose purpose is reading records for audits: a Console Admin API key created after that API is turned on can read activity records, the Activity Feed, through it. An administrator who wants those records should turn the API on first and create the key second. Administering a Claude Console organization also covers data residency, which sets where inference runs and where data is stored.

The innermost layer, the workspace, is found in Claude Console organizations. Each one has a default workspace, and a company can add others, perhaps `search-team` and `billing-team`, or `development` and `production`. A workspace added this way can have its own members, its own spend limits, and its own rate limits.